**Q: Does Claude Mythos Preview treat the `thinking` parameter like the other models that always think?**

Mostly, with one difference. Claude Mythos Preview is the only always-on-thinking Claude model that accepts extended thinking, which is `"thinking.type.enabled"` with `budget_tokens`. If you don't specify `thinking`, it defaults to adaptive mode. Accepting extended thinking doesn't make thinking optional, though. Sending `thinking: {"type": "disabled"}` still returns a 400 `invalid_request_error`, with its own wording:

```text
"thinking.type.disabled" is not supported for this model. Thinking defaults to adaptive mode when not specified; use "thinking.type.enabled" with "budget_tokens" for extended thinking.
```

The fix for that error matches the other always-on models: omit the `thinking` field, and lower the effort level to reduce cost or latency.